**What text comes with a notification?**

*Beginner question, sorry. When my Claude Agent SDK `Notification` hook gets called, is there readable text I can show to a person, or do I have to write my own description?*

There's text ready to use. Every notification passed to a `Notification` hook, the callback that receives the agent's system notifications, includes a `message` field with a human-readable description. It may also carry a `title`, but that field is optional, so don't assume that it's present. In TypeScript, cast the input to `NotificationHookInput` to reach `message`:

```typescript
import { HookCallback, NotificationHookInput } from "@anthropic-ai/claude-agent-sdk";

const notificationHandler: HookCallback = async (input, toolUseID, { signal }) => {
  const notification = input as NotificationHookInput;
  console.log(`Agent status: ${notification.message}`);
  return {};
};
```

A Python callback can read it with `input_data.get("message", "")`.